**`inline-tools-2026-09-15`: the deciding factor for changed tools**

`inline-tools-2026-09-15` is the Claude API beta that determines how to handle a tool whose definition changes under the same name during a conversation. It matters on models with preserved thinking, such as Claude Fable 5.1, where each thinking block is bound to the set of `tools` that preceded it. Where the beta is available, the application sends the changed definition by value. Where it is not, the recommendation is to freeze each tool's text for the life of the conversation and replay it, which leaves the definition stale but valid.